Loading skills from a GitHub repository is the route Claude Managed Agents offers when the codebase, and not an upload, should be the origin of an agent's skills. It suits teams that prefer their skills to stay in the repository they already work in. The mechanism is discovery: at session start, skills in the repository's root `.claude/skills` directory are found and supplied to the session.